**Q: Building a cost dashboard. Which response field holds search and fetch counts?**

Read `usage.server_tool_use` in the Claude API response. Web search, a server-side tool, appears there as `web_search_requests`, and web fetch appears as `web_fetch_requests`. Both sit next to the token fields: `input_tokens`, `output_tokens`, `cache_read_input_tokens` and `cache_creation_input_tokens`. A response with one fetch looks like this:

```json
{
  "usage": {
    "input_tokens": 25039,
    "output_tokens": 931,
    "cache_read_input_tokens": 0,
    "cache_creation_input_tokens": 0,
    "server_tool_use": {
      "web_fetch_requests": 1
    }
  }
}
```

One search shows up as `"server_tool_use": {"web_search_requests": 1}` instead. For the dashboard, price searches at $10 USD per 1,000 on top of tokens. Fetches carry no per-use fee, so their cost is already in the token fields.